The workspace is the isolation boundary for files in the Claude Files API. A multitenant application should therefore create a separate workspace for each tenant, which gives that tenant's data hard isolation from every other tenant. By default an organization can have up to 1,000 workspaces, and it can contact its account team if it needs more.